`token_endpoint_auth`, a field in the `refresh` block of an `mcp_oauth` vault credential in Claude Managed Agents (beta), is a discriminated union with three values of `type`. `"none"` suits a public OAuth client that has no secret. `"client_secret_basic"` suits a confidential client whose secret travels via HTTP Basic auth. `"client_secret_post"` suits a confidential client whose secret goes in the request body. The shapes, one per line:

```json
{ "type": "none" }
{ "type": "client_secret_basic", "client_secret": "..." }
{ "type": "client_secret_post", "client_secret": "..." }
```